**Worked example: classifying six failed Files API requests**

A developer building on the Claude Files API, which stores uploads and identifies each by a `file_id`, collects six failures from a test run. Most are 400 errors, so the status alone does not identify the cause.

1. *An upload named `summary?.txt` returns 400.* The question mark is forbidden in file names, along with `<`, `>`, `:`, `"`, `|`, `*`, `\`, `/` and Unicode characters 0–31. Names must also have 1–255 characters.

2. *A 700 MB upload returns 413.* The file exceeds the 500 MB limit per file. The separate 1 TB organization storage limit would have returned 400.

3. *A Messages request with an image file in a `document` block returns 400.* The file type doesn't match the block type. The Files API works on every model, and Messages requests reference files in `document`, `image` or `container_upload` blocks, so the fix is an `image` block.

4. *A 500 MB plain text file uploads, then fails with 400 in `/v1/messages`.* It is within the upload limit but larger than the context window.

5. *Downloading a previously uploaded file returns 400.* Uploads are marked `"downloadable": false`. Downloads work for files that skills or the code execution tool created.

6. *A request with a mistyped ID returns 404.* The body has `"type": "error"`, a `request_id`, and an `error` object whose type is `not_found_error` and whose message reads like "File `file_011CNha8iCJcU1wXNR6q4V8w` not found." A correct ID that the caller cannot access gives the same status.